**Which listings a marketplace session may stage changes against**

Only listings returned by a session's own tools are open to staged changes from that session; every other listing in the marketplace is out of its reach. A staged change is a proposed write made through a `stage_*` tool such as `stage_price_update`. This limit holds in the anthropics/commerce-agents reference merchant agent because provenance and caps are kept per session, as the marketplace rules of the commerce-merchant-operations skill state.